More than 100 commits on a pull request is enough for it to be handled as agent-authored, since the complete list of commits cannot be verified at that size. A crash does not let a PR through either: an unhandled error produces a non-zero exit, the required status never turns to success, and merging stays blocked. Together these two rules make up the fail-closed design described in the threat model of Agent Approval Check, published in anthropics/claude-code-action.